An administrator at a property management company tries to turn down an integration for Claude and gets a failure back. A colleague, it turns out, had already said yes to it the week before.

The beta Connector Requests API on the Claude platform reports this case as `connector_request_approved`, with HTTP status 400 and details of type `BetaConnectorRequestApprovedErrorDetails`, which carries:

```
error_code: "connector_request_approved"
```

A Connector Request is the organization's record of members asking for a directory connector. This error means that the request is already approved and no member is waiting on it, so it cannot be denied. Both conditions are part of the meaning: the approved state and the absence of waiting members. If the administrator's aim is that members should not be able to ask for the connector again, the step to take is setting a Connector Request Block.